**Our image keeps app config under `/etc/app`. Can the Claude SDK load Anthropic profiles from there instead of a home directory?**

Yes. Set `ANTHROPIC_CONFIG_DIR`, which the SDK checks first when locating its configuration directory:

```bash
export ANTHROPIC_CONFIG_DIR=/etc/app/anthropic
```

A profile named `production` then loads from `/etc/app/anthropic/configs/production.json`, since profile configs live at `<config_dir>/configs/<profile>.json`.

Without that variable, the location depends on the operating system. Linux and macOS share one default, `~/.config/anthropic`, while Windows uses `%APPDATA%\Anthropic`. The secret credentials file for a profile is also relative to this directory, at `<config_dir>/credentials/<profile>.json`, so moving the directory moves that path too.